DoD Impact Level 2 (IL2) is the Department of Defense authorization level that Anthropic announced for Claude on Google Cloud's Vertex AI on April 2, 2025. According to that announcement, defense contractors and agencies can use Claude within environments authorized up to IL2 when they are working with non-controlled unclassified information. Anthropic said this enables a broader range of defense use cases.